An engineering lead is scoping a virtual events app and asks which kinds of sound her team can pull out of a live session: the whole room, one voice, or a presenter's shared screen.

The Zoom Video SDK for Windows covers all three with raw audio callbacks on `IZoomVideoSDKDelegate`, the interface that an app subclasses to receive callbacks. The Zoom plugin's raw audio capture guide, in Anthropic's knowledge-work-plugins repository, lists them. `onMixedAudioRawDataReceived` carries all participants combined. `onOneWayAudioRawDataReceived` carries one user's audio and requires special setup. `onSharedAudioRawDataReceived` carries screen share audio. Each receives an `AudioRawData*`, the object holding the PCM samples, and only the per-user callback also receives the user.

```cpp
class MyDelegate : public IZoomVideoSDKDelegate {
public:
    void onMixedAudioRawDataReceived(AudioRawData* data) override {}
    void onOneWayAudioRawDataReceived(AudioRawData* data,
                                       IZoomVideoSDKUser* user) override {}
    void onSharedAudioRawDataReceived(AudioRawData* data) override {}
    // ... other callbacks
};
```